Before launch, the developer of a food bank's volunteer assistant reviews the system prompt. It covers tone and opening hours but never mentions that 45 tools for shifts, donations and deliveries sit in a catalog, unloaded until Claude looks for them.

That catalog is served by the tool search tool on Claude Platform, which keeps definitions marked `defer_loading: true` out of the context window until a search finds them. A recommended optimization is a system prompt section describing the categories of tools available. For a workplace setup, the wording could be: "You can search for tools to interact with Slack, GitHub, and Jira."

The food bank's version follows the same pattern:

```text
You can search for tools to manage volunteer shifts, record donations, and plan delivery routes.
```

The sentence names categories, so the 45 individual definitions stay deferred in the `tools` array.